Live streaming a Zoom webinar touches three endpoints in the Zoom plugin's granular OAuth scopes reference, which sits in the anthropics/knowledge-work-plugins GitHub repository. Fetching the join token for live streaming is listed with two scopes only, `webinar:read:live_streaming_token` and its `:admin` form, without a `:master` form. Reading stream details and updating a stream each have base, `:admin` and `:master` forms, and their base scopes are `webinar:read:livestream` and `webinar:update:livestream` respectively.